Before installing a browser extension that lets Claude work in her open tabs, a recruiter asks a simple question: does Anthropic end up with a history of the pages she visited or what she typed to Claude?

The extension is Claude in Chrome, which her organization uses with Claude Desktop on third-party (3P) under the Enterprise Admin Console. It checks website addresses against Anthropic's site safety list, and Anthropic retains basic logs of those checks. The logs hold four things: the user's account ID, the IP address, the timestamp of the request, and the OS/Chrome version. They include no URL, no page content, and no prompt content. One addition applies when a checked site is on the safety list: Anthropic then also records that site's host name, category, signed-in status of the check, and time, in a record with no account ID, organization ID, or IP address.